An infringement claim can face a threshold requirement or a defense. Examples of the first kind are the fame needed for dilution and the registration prerequisite; the second kind includes the § 512 safe harbor, invalidity, inequitable conduct, preemption, reverse engineering, consent, license, laches and the statute of limitations. Which items appear depends on the right being triaged. They are flagged under the heading "Defenses and thresholds" in the memo template of `/ip-legal:infringement-triage`, published in Anthropic's claude-for-legal repository.